**Auto mode and mid-session model switching on Amazon Bedrock**

Auto mode narrows the set of models that Claude Code will move to when Amazon Bedrock rejects the session's model as unavailable to your account. In that mode, Claude Code only switches to a model that auto mode supports on Amazon Bedrock. If no fallback model chain is configured and none of the models Claude Code tries is available, the request fails.